**Three researchers, and only the coordinator's words appear live**

In a Claude Managed Agents (beta) session, a coordinator has delegated to three research subagents. The app holds one connection, to the session-level stream, and sees live text from the coordinator alone. That result follows from thread scoping: previews on the session stream cover only the primary thread, whatever the client passes to it. To watch a researcher's text as it is generated, the app connects to that researcher's own thread stream, `GET /v1/sessions/{sid}/threads/{tid}/stream`, where `{tid}` is the subagent's thread id.